**What exactly do I set to get threshold compaction in the Claude SDK tool runner? I figured it adds the beta for me.**

It doesn't, so there are two things to set. First, put an entry of type `compact_20260112` in the `edits` array of the runner's `context_management` request parameter:

```json
{
  "context_management": {
    "edits": [{ "type": "compact_20260112" }]
  }
}
```

Second, supply the `compact-2026-01-12` beta yourself when creating the runner. The tool runner, itself a beta SDK feature that loops over Claude's tool calls, won't attach that beta on your behalf. With both in place, the API summarizes the conversation when it reaches the token threshold, and the runner returns that summary in subsequent requests.